**Oldest-first is the only legal way to shed thinking, correct? I need to drop the latest blocks.**

You can drop the latest ones. Preserved thinking on the Claude API, which verifies `thinking` blocks when you replay them, accepts three kinds of removal: oldest first, from the end, or all of them. Anthropic documents all three under "Leave out thinking".

The survivors must be an unbroken run of the original sequence. From blocks A, B, C and D, keeping A and B works, keeping C and D works, and keeping A and D does not. A permitted cut costs the removed reasoning, while the kept blocks stay valid.

Check two things when cutting from the end: back-to-back thinking blocks in a turn go together, and a turn still awaiting a `tool_result` should keep its thinking.